**The screen says one thing and the JSON says another**

"This rule is marked Read-only in claude.ai, so why did your script manage to change it?" An administrator at a fitness app company sends that message to the developer who maintains Claude's network rules. The developer checks the JSON for the rule and sees `"read_only": false`.

Both displays are correct, because they describe different things. The rule is a domain entry in a Claude Tag Bundle, managed through the Claude Tag API (beta, Claude Enterprise organizations only). The entry's `read_only` field is `true` when the entry has a setting that the API can't set, and updates or deletes then return `400` with `domain_read_only`. The **Read-only** label in claude.ai describes the entry's allowed methods. The field is also unrelated to Claude Tag read-only mode. To decide whether an entry is locked against API edits, the script should use the `read_only` field, never the label.